**If we self-host the sandbox, how does that affect retention and ZDR for Managed Agents?**

Claude Managed Agents (beta) is not eligible for zero data retention (ZDR), with a single exception: self-hosted Managed Agents under Legacy ZDR. Outside that case, don't expect ZDR to apply.

Sessions are stateful resources, and a session's transcript persists until you delete it. Choosing a cloud or a self-hosted sandbox does not change how long Managed Agents keeps session history.

Cleanup is therefore something you arrange. Copy the session events you want to keep into your own logs, then delete the sessions you no longer need.